To get a multi-part job done in a new Claude project, a Team or Enterprise member describes it once in the project's main chat, and Claude creates threads to manage the work and carry it toward completion. The member has two ways to stay involved: watching progress from the main chat, or opening an individual thread to steer specifics. Anthropic calls this main chat the coordinator, part of the redesigned projects beta.